Registered middleware stays active on an Anthropic SDK client whose HTTP client has been replaced. Middleware is your code around each request, and its "before" part is whatever precedes the call to the next handler. All of that code finishes before the request reaches the HTTP client. In this Python example, `my_http_client` stands for your own HTTP client, and the log line prints before it receives the request.

```python
from anthropic import Anthropic

def logging_middleware(request, call_next):
    print(f"-> {request.method} {request.url}")
    return call_next(request)

client = Anthropic(middleware=[logging_middleware], http_client=my_http_client)
```